# Decision guide: finding the variant that matches a `web_fetch` URL rule in `anthropic_beta_agents`

The Anthropic Terraform provider (public beta) includes the `anthropic_beta_agents` data source, which lists agents with read-only attributes. An agent's rules about where fetchable URLs may come from are reported under `items.tools.agent_toolset_20260401.configs.web_fetch.url_sources`. The questions below match an intended rule to the variant that expresses it.

**Is the rule about URLs in the text of user messages?** That is the `user_input` block. Its choices are `all` and `none`, and neither has attributes. The `except` and `only` variants found in `server_tool_results` do not exist here.

**Is the rule about URLs in web_search or web_fetch results?** That is the `server_tool_results` block, and the next four questions apply.

**Are certain tools shut out?** Their names appear in `server_tool_results.except.tools`, the list of tools whose results do not contribute URLs. It has at least 1 entry and at most 128, and no name repeats.

**Is no tool shut out?** The variant for this is "all". An `except.tools` list with zero entries is rejected.

**Are certain tools let in by name?** Their names appear in `server_tool_results.only.tools`, the list of tools whose results contribute URLs. The bounds match those of the exclusion list: 1 to 128 entries, each named differently.

**Is no tool let in?** The variant for this is "none". An empty `only.tools` list is rejected in the same way as an empty `except.tools` list.